**I opened `test-fixtures/corpus/threads/INC-2045.md` in Anthropic's oncall-kit repo and it reads like a real Slack thread about an expiring cert. Did this happen, and why is it there?**

It did not happen. The file's heading marks it "FICTIONAL — test fixture", meaning made-up data kept for testing in the oncall-kit GitHub repository. In the thread, dated 2026-06-03, a bot reports `cert-expiry` firing at 08:31, and the fictional responder Dan Kovac checks it against the team's usual four incident patterns. None fit, so he writes "none match; going first-principles" and diagnoses it without a known pattern. He traces it to a cert expiry warning on an internal CI dashboard and rotates the cert. A message marked +18m reports metrics back to baseline.